**A Competitive Programmer's View of Coding Agents: Niklas Gustavsson of Spotify**

Niklas Gustavsson, Chief Architect and VP of Engineering at Spotify, has always enjoyed the problem-solving side of programming, to the point that he sometimes does competitive programming in his spare time as a mental exercise. In Office Hours, an interview series in which Claude Code creator Boris Cherny of Anthropic talks with technical leaders, Gustavsson admitted that the arrival of AI coding tools had worried him personally. His question to himself was whether he would lose "that part of the hard mental challenge of solving problems."

His working day has since changed. He told Cherny that he now has five agents running in the background, and that he interacts with them very differently from how he worked a year or two before. The fear did not come true. "It's turned out that I was wrong," he said: the thing he likes is solving problems, and the method he uses to solve them is not the most critical piece for him.

Gustavsson reported two gains. He said he is more productive, in that his work brings more value, and he can tackle problems that were previously beyond him. His example was unfamiliar code: he can now jump into code bases that once would have cost him days or weeks to learn, and contribute to them.

When Cherny asked what he would tell engineers who have been in the profession for a while, Gustavsson suggested concentrating on the types of problems they are able to solve, giving the tools a shot, and finding a way of using them that they like. He said more than once that this transition is personal and that different people will have to make it in different ways.